The **Gene** tab in a Claude Science single-cell map, the interactive view where each dot is a cell, shows where a gene is active: the user selects **Gene** and searches for it. When the search finds nothing because the map lacks that gene, Claude can add it on request. Cell type names on the map are also selectable, and selecting one reveals the number of cells of that type and the genes that mark it. These controls work on a computer.